**Q: I found the `browser-toolset` folder in anthropics/claude-quickstarts. I assume it's a ready-made browser agent that I can deploy as is?**

No, it isn't meant for deployment. That folder is the Browser Toolset Quickstart, the minimal Chrome DevTools Protocol (CDP) example of Claude's browser toolset, `browser_toolset_20260801`, written in both Python and TypeScript. Its example driver, the code that runs the model's browser calls, is only a few hundred lines long. It drives a single Chromium tab over raw CDP and implements five of the toolset's tools. The README says what the driver is for: "It shows the interface. It is not production code."